An engineer at an online tutoring company wants help checking students' browsers and microphones before lessons, and he tries to find a way to call up the Zoom plugin's diagnostics material himself. The material lives in the probe-sdk skill of the partner-built Zoom plugin for Claude, in Anthropic's knowledge-work-plugins repository, and its front matter says that users do not invoke it:

```yaml
name: probe-sdk
user-invocable: false
```

It is a reference skill for the Zoom Probe SDK. Its description says to use it after routing to a preflight workflow, that is, checks made before users join. The cases that it names are testing browser compatibility, media permissions, audio or video diagnostics, and network readiness. His browser and microphone checks fall within those cases.